A nurse reviewer hears that an AI tool will assess requests for advance approval of care, and she asks two things: what the first stage covers, and whether it can recommend turning a patient down.

In the Prior Authorization Review Skill in Anthropic's anthropics/healthcare repository, the first stage is Subskill 1, "Intake & Assessment", defined in references/01-intake-assessment.md. It is one consolidated subskill that collects the request details, validates provider credentials and medical codes, searches for applicable coverage policies, extracts clinical data and maps it to policy criteria, assesses medical necessity, and generates a recommendation.

The subskill lists the recommendation values as APPROVE/DENY/PEND, but the skill's README narrows that. In default mode the AI recommends only APPROVE or PEND and never recommends DENY. The decision logic is configurable in the skill's rubric.md file, and every recommendation is a draft that requires human review.